**Running scheduled legal workflows behind your own orchestrator**

A team that wants a docket watcher or a renewal watcher running behind its own orchestrator can deploy it as a Claude Managed Agent. Five scheduled agents are available this way, each identified by a slug: `launch-radar` (launch radar), `diligence-grid` (diligence grid), `docket-watcher`, `renewal-watcher` and `reg-monitor` (regulatory feed monitor). With the API key exported, one command deploys one agent:

```bash
export ANTHROPIC_API_KEY=sk-ant-...
scripts/deploy-managed-agent.sh docket-watcher
```

The agents and the deploy script ship in Claude for Legal (`anthropics/claude-for-legal`).